**Troubleshooting: symptoms of a traditional ML ticket classifier that point toward Claude**

These entries describe problems that support teams see with traditional machine learning (ML) ticket classifiers, and how routing with Claude addresses each one.

**Symptom: the catch-all queue keeps filling up.** Outliers and ambiguous tickets are a known weakness of traditional ML systems, which frequently misclassify them or drop them into a catch-all category. Claude is better at interpreting context and nuance in a ticket. That can potentially reduce the number of misrouted or unclassified tickets that someone must fix by hand.

**Symptom: nobody can say why a ticket went where it did.** Many traditional models reveal little about how they decide. Claude can attach a short explanation to each classification, which helps the team trust the automation and adjust it when needed.

**Symptom: every new language means a new project.** Traditional approaches typically need a separate model or an extensive translation process for each supported language. Claude classifies tickets in various languages without either, which streamlines support for a global customer base.

**Symptom: routing follows words rather than meaning.** Bag-of-words models and simple pattern matching, common in traditional ML, fit poorly when the rules rest on semantic understanding. Claude is strong at applying rules when a class is specified by conditions instead of examples.

**Before replacing the classifier.** Study how the support team routes tickets today. Find out which automated rules or workflows exist and in which cases they fail, and how people deal with ambiguous tickets. Knowing more about how humans handle these cases makes it easier to work with Claude on the same task.